Which colleagues won deals like this one, and how did buyers voice their concerns? A salesperson with a CRM connected to Claude can get both answers in one place: the names of reps behind similar wins, plus excerpts from deal notes showing how worries such as integration and timeline came up. Alongside those sit a breakdown of each deal and patterns covering cycle length, discounts, objections and win rates by cycle length. Claude delivers all of this in a deal preparation artifact.